During a software vendor's training calls, answers to attendee questions get lost among unrelated comments. Devon, who maintains the vendor's Windows meeting client, wants to tell which incoming messages are replies within a conversation.

The Zoom Meeting SDK supports threaded conversations, and the Windows chat example in the Zoom plugin for Claude (anthropics/knowledge-work-plugins) shows the test. Inside `onChatMsgNotification`, the callback for new messages, it calls `chatMsg->GetThreadID()` on the `IChatMsgInfo` message object. It treats the message as a threaded reply only when the returned ID is both non-null and non-empty:

```cpp
const zchar_t* threadId = chatMsg->GetThreadID();
if (threadId && wcslen(threadId) > 0) {
    std::wcout << L"  Thread ID: " << threadId << std::endl;
}
```

The condition has two halves: `threadId` rules out a null pointer, and `wcslen(threadId) > 0` rules out an empty string. A message failing either half prints no thread line.